The link between a cloud account and an Anthropic organization, made so that user profile IDs for end customers work on Amazon Bedrock or Claude Models on Google Cloud (Google managed), can't be removed by the platform itself. It can also alter what the AWS account or Google Cloud project has access to. Access granted earlier by Anthropic, for instance a data retention exemption, can come to an end. On Claude Models on Google Cloud (Google managed), all end customers in the project can receive zero data retention (ZDR) after the company accepts ZDR terms.